The Skills setting is a single switch that an Owner of a Claude Enterprise organization turns on or off in Organization settings > Plugins & skills, in the "Policy" tab. Under the HIPAA configuration for Claude Code (local mode) and Cowork (local mode), it controls skills that ship with Claude Code, skills in a member's Claude account (uploaded by the member or provided by the organization), and the organization plugin marketplace. All three remain off until Skills is on, and Anthropic's Business Associate Agreement (BAA) covers none of them.